**Q: I keep hearing that Anthropic is always updating Claude's data. So whichever Claude model I pick should be current, right?**

Not quite. Anthropic is constantly updating Claude's data, but each Claude model still has its own knowledge cutoff, which is the date up to which that model's training data runs. The cutoff belongs to the specific model, so two models can differ by months or years. Claude Opus 5.6, for example, was trained on data up until October 2026, while Claude Haiku 4.5 was trained on data up until July 2025 and Claude Opus 3 on data up until August 2023. To judge how current a Claude model's knowledge is, check the cutoff for the exact model name and version that you are using.